**Surely Anthropic's own Kubernetes chart supports everything in Claude Managed Agents, custom tools included?**

It doesn't support custom tools. `cma-sandboxes` is Anthropic's Helm chart for running each Managed Agents (beta) session in a pod of its own, and what runs in those pods is the `ant` CLI worker. Managed Agents custom tools aren't supported there, so check whether your agent defines any before you choose the chart. Memory stores are a different case: the pods do support them, with the default sync settings. An agent that keeps notes in a memory store and has no custom tools fits the chart on both counts, while one that depends on a custom tool doesn't.